**I'm new to this and was going to key my report on the group's name since it's readable. Any reason not to?**

Yes: the name can be null. In responses from the Claude API's List User Activity endpoint (`GET /v1/organizations/analytics/users`, Claude Enterprise organizations, `read:analytics` key), `rbac_group_name` is the resolved display name of an RBAC group. It comes alongside `rbac_group_id` when name resolution is available. If the group has been deleted, or its name could not be resolved, `rbac_group_name` is null.

Key your report on `rbac_group_id` instead, which remains the stable identifier, and use the name as a label when one exists. You get `rbac_group_id` by grouping the request with `group_by[]=rbac_group_id`.